**Case Walkthrough: From a Refund to an "Applied balance" Line on a Claude Team Plan**

A bookkeeper at an organization with a Claude Team plan, purchased directly on the web, holds an invoice that includes tax. Afterwards the organization is marked tax-exempt, and Anthropic refunds the tax on that invoice.

The bookkeeper's first instinct is to ask for a corrected invoice. None will come, since an issued Team plan invoice can't be edited or reissued. What arrives is a credit note, the document Anthropic provides when it refunds part of an invoice after issuing it. The credit note references the original invoice, which tells the bookkeeper which charge it belongs to.

A credit note is one of two sources of credit on an organization's account. The other is an overpayment on an earlier invoice. Credits from either source are applied to the organization's next invoices automatically.

When credit pays toward an invoice, that invoice shows a line called "Applied balance." The line is easy to misread. It adds no new charge, and it is not a discount on the invoice either. It reports that existing credit covered some or all of the invoice.

Suppose, with purely illustrative figures, that the next invoice totals $400 and shows an applied balance of $30. "Amount due" is the total minus the applied balance, so it reads $370, and the organization's payment method is charged $370.

The same rule about issued invoices governs billing details. If an owner updates them in Organization settings > Billing, the new details begin with the next invoice, and earlier invoices are untouched.